The MCP connector in Claude Managed Agents (beta) is the feature that links an agent to Model Context Protocol (MCP) servers. It opens its connections from Anthropic's side, not from your infrastructure. As a result, any server used through the connector must expose an HTTP endpoint that Anthropic can reach. That endpoint can be reachable directly, or it can be reached through an MCP tunnel.